**Removing the mode where site actions go unreviewed**

Clicks, drags, and typing by Claude in the built-in browser of Claude Desktop on third-party (3P) can be checked and blocked by the Auto mode safety classifier, wherever Auto mode is available. One permission mode skips that check. From version 20.24353.0, bypass permissions mode lets site actions run with neither a review nor a substitute approval prompt, and turning Auto mode off doesn't bring a prompt back. On older versions, the review in this mode lasts until Claude Code's built-in safety check ends. Admins who don't want the mode offered set `disableBypassPermissionsMode` to `true`.